Automated verification of regulatory requirements was an ongoing project at Lotte Homeshopping when Anthropic's case study of the company was written. The Korean home shopping operator, which runs its quality assurance assistant Moni on Claude, was then integrating systems for this purpose. The example of such a requirement given in the case study is Korea's product safety standard, known as KC certification.